**Netskope One and Claude Enterprise**

Netskope's integration with the Claude Compliance API connects Claude Enterprise directly to the AI security features of the Netskope One platform. The Compliance API is how Anthropic lets security and compliance tools monitor Claude activity. Through it, Netskope delivers asset, identity, and activity visibility, policy enforcement, data security, and security posture management, all within the workflows that security and compliance teams already rely on. The integration is available in private preview.